**Structured outputs in the Claude Agent SDK**

An agent that answers in prose suits a person reading its work in a terminal. The same answer is awkward when the reader is a program, because free text is hard to pipe into a downstream system. The Claude Agent SDK addresses this with *structured outputs*, a feature in which the model returns JSON in place of free text, and that JSON is validated against a schema written by the developer.

A *schema* here is a description of the output's shape: which fields exist and what type of value each one holds. Anthropic's agent-sdk-workshop, which works with Python agents, expresses the schema in ordinary Python, as either a standard dataclass or a TypedDict.

Validation comes with a retry mechanism. When the model produces something that fails to match the schema, the SDK tells the model to try again. Malformed JSON therefore never reaches the developer.

The workshop's account-intelligence agent shows the result. With structured outputs in place, its briefing on a customer account arrives like this:

```json
{
  "account_id": "A-2201",
  "health": "at-risk",
  "confidence": "high",
  "positive_signals": ["Usage up 40% QoQ", "88% seat utilization"],
  "risk_signals": ["Executive sponsor departure (Feb 4)"],
  "recommended_play": "Identify new champion before renewal. Move conversation earlier."
}
```

Python's `json.loads()` can parse this output, and the parsed values can be fed straight into Salesforce, a dashboard or an alert system. That step is what lets an agent built as a demo be plugged into a working pipeline.